# How to Concept a Homepage in Claude Cowork, Following Zapier's Workflow

These steps follow the process that Joe Stych, Zapier's Head of Product Marketing, described in Anthropic's customer Q&A on Claude Cowork.

1. **Connect the context.** Stych connected Cowork to Zapier's homepage, to a custom skill he built with the team's product marketing (PMM) guidelines, and to internal tools through Zapier MCP. That connection let Cowork pull from Slack threads, Glean searches and whatever other context it needed.

2. **Supply two inputs.** The existing homepage serves as the baseline. The second input is project-specific product marketing guidance on voice, positioning intent and operating context. Both are loaded through custom skills, which are reusable instructions that encode how the team writes and thinks about positioning.

3. **Let Claude draft.** In Stych's workflow, Claude navigates to the live page in Chrome, identifies core page modules and produces an HTML mockup of a revised homepage aligned to the new positioning. In the case he described, a shareable draft took about 15 minutes. He sent it to Zapier's CMO and CEO, and it had enough fidelity to evaluate copy direction and page structure before deeper production work.

4. **Edit by direction.** Stych gives directional edits and lets Cowork regenerate. He said the hard part now is judgment: knowing when a line sounds wrong, catching a bad metric before it ships and noticing when messaging drifts from what the product actually does.

5. **Capture lessons.** Stych ends every working session by asking, "what should we remember from this?" Claude captures the answer so that sessions compound. He credited skills with making the process repeatable without re-prompting from scratch, and he called treating Cowork as a conversation that ends the biggest mistake people make.